The Acme Insurance claims adjuster agent is the running example in "Cost Optimization on the Claude API," a Claude Cookbook guide published on August 9, 2026. Acme Insurance is a fictional auto-insurance company, and the agent works through its claims using synthetic data. The guide picked this scenario to anchor its cost optimization exercise in reality: it is meant to embody the kind of use case that Anthropic's Applied AI team might face in the field.